**How does paging work when listing files in the Claude Files API, and what's the biggest batch I can pull per call?**

The ceiling is 1,000 files per request. The `limit` parameter sets the page size, and it defaults to 20. Results are ordered newest first.

Paging is cursor-based. Each response includes a `next_page` cursor, and passing that value back as the `page` parameter fetches the following page.

In the Python SDK, the basic call returns the first page:

```python
import anthropic

client = anthropic.Anthropic()
files = client.files.list()
print(files)
```

The SDK also provides auto-pagination helpers for moving through further pages. With the default `limit`, the call above covers at most your 20 most recent files.